**Q: Side by side, what actually separates Claude Opus 5.6 from Claude Opus 5.5 in the headline specs?**

Among these headline specs, the knowledge cutoff is the one that changes.

| Spec | Claude Opus 5.5 | Claude Opus 5.6 |
| :---- | :---- | :---- |
| Context window | 1M tokens | 1M tokens |
| Max output (synchronous Messages API) | 128K tokens | 128K tokens |
| Base price per million tokens, input / output | $4 / $20 | $4 / $20 |
| Thinking | Adaptive (always on) | Adaptive (always on) |
| Default effort on the Claude API | `medium` | `medium` |
| Reliable knowledge cutoff | June 2026 | October 2026 |

The cutoff is the date through which a model's knowledge is most extensive and reliable. Lifecycle differs as well: Opus 5.6 is the current Opus model, while Opus 5.5 is legacy but still available.